**The re-clone step in Claude Code background auto-update**

The re-clone is what Claude Code does after its background auto-update check of a plugin marketplace when the check finds new commits, or when it fails because it can't reach or authenticate to the remote. Claude Code clones the marketplace again and replaces the existing checkout with the new clone. Should that clone fail, the existing checkout stays in place. On large repositories the re-clone can time out. A checkout that is already up to date is left as it is.